**My Claude Cowork postmortem draft is decent, but it doesn't read like our best write-ups, and I can't tell which parts to double-check. Any tricks?**

There's one for each problem. For style, drop an example you like into the working folder, the folder you pointed Claude at for this incident. Claude matches that example's structure and voice, so pick a postmortem your team thinks is well done.

For knowing where to check, ask Claude to mark its own uncertainty by adding this line to your prompt:

```
flag anything you're not confident about
```

The flagged items tell you where to look first when you review the draft.